Kenji maintains an internal search assistant at a consulting firm. It finds relevant passages in past reports and hands them to a model, and he now has to add years of chart-heavy client presentations to the index. His first idea is to feed the PDFs straight into his embedding step.

This setup is RAG (retrieval-augmented generation), and the Claude Cookbook recipe "Working with charts, graphs, and slide decks" warns that introducing multimodal PDFs into embeddings can cause problems. The recipe instead uses Claude's vision capabilities to convert the deck into a text representation. Kenji sends each deck to the Claude API as a base64 `document` block with `media_type` set to `application/pdf`, along with a prompt asking Claude to narrate every page in detail. The recipe does this with `claude-sonnet-5-5` and the Anthropic Python SDK. The narration is plain text, so it works with vector search.